Writing `"20"` for a $20 spending limit on a Claude Managed Agents session would cap it at twenty cents, because the amount is expressed in cents; the right value is `"2000"`, just as `"500"` is $5. Timing matters too. The cap can be adjusted or dropped later, yet it cannot be added after creation. Both points concern the optional `budget` field, shown in TypeScript with `currency` as a variable:

```ts
await client.beta.sessions.create({
  agent: agent.id,
  environment_id: environmentId,
  budget: { type: "limit", max_list_cost: { amount: "2000", currency } },
});
```